`/legal-hold --status` is the reporting mode of the `legal-hold` skill in the litigation-legal plugin, part of Anthropic's claude-for-legal GitHub repository. It reads `_log.yaml`, the plugin's matter log, and produces a legal hold status report covering the whole portfolio. Counsel can run it as its own command with no matter slug (the short identifier of a single matter), or `/portfolio-status` can invoke it as one section of the portfolio rollup.

```
/legal-hold --status
```